**Q: We run the Claude Agent SDK on serverless hosts, and the next request usually lands on a different machine. How can it resume a session? And does external storage mean nothing touches local disk?**

Pass a session store adapter, named `session_store` / `sessionStore` in the SDKs. With the adapter in place, the SDK mirrors transcripts to your own backend, and another host can resume them. This is the mechanism for stateless containers and serverless hosts.

On the second point, local disk is still used. The Claude Code subprocess writes to local disk first, and your backend receives a mirror of the transcript.